**So a subagent runs `cat` on a gigantic log file, or kicks off something that never exits. What happens in Anthropic's orchestration mode example?**

Two constants in the Python version of this Claude API example handle those cases:

```python
BASH_TIMEOUT_SECONDS = 60
TOOL_RESULT_MAX_CHARS = 8000
```

The bash handler runs each command with a 60-second timeout, so one that never exits comes back as an error. For commands that finish, it captures stdout and stderr together and cuts the combined text at 8000 characters, which keeps a runaway command from flooding the context window. These limits bound time and output size only. The handler has no sandbox, and a command can do anything the launching process has permission to do.